A developer working through Claude Platform 101, the course on building on the Claude Platform, may want the Python samples to run through their AWS account on Claude in Amazon Bedrock. Not every sample will carry over, because some depend on features unsupported there. For the rest, wherever a client is built with `anthropic.Anthropic()`, change the model ID to its `anthropic.`-prefixed form (Claude Sonnet 5 is `anthropic.claude-sonnet-5`) and import and create `AnthropicBedrockMantle` instead:

```python
from anthropic import AnthropicBedrockMantle

client = AnthropicBedrockMantle(aws_region="us-east-1")
```